To expand what Claude can do for financial services, Anthropic released a group of Cowork updates together. Claude gained the ability to carry context between Excel and PowerPoint. Anthropic built five finance plugins of its own, FactSet and MSCI data became reachable through two new MCP connectors, and the partners LSEG and S&P Global each created a plugin. The post in which Anthropic announced these changes is titled "Cowork and plugins for finance."